**Which ID prefix goes with which object in a federation rule call**

Four kinds of object meet in the Claude API example for creating a federation rule, and each has a recognizable tagged ID. The federation issuer, whose tokens the rule accepts, is passed in `issuer_id` with an ID starting `fdis_`. The service account in `target.service_account_id` has an ID starting `svac_`. The workspace for which the rule is enabled goes in `workspace_id` and starts with `wrkspc_`. The new rule itself, returned as `id` by `POST /v1/organizations/federation_rules`, carries the prefix `fdrl_`.